Upgrades within a Claude model family never solved fewer tasks on the coding benchmarks Anthropic used to compare models, and most cost less per solved task. Two upgrades on SWE-bench Pro problems cost more per solved task while solving more: Claude Opus 5 against Claude Opus 4.8, and Claude Fable 5.2 at `high` effort against Claude Fable 5.1. Research gave a different pattern. On the research benchmark DeepResearch Bench II, Claude Fable 5.2 cost less per task than Claude Fable 5.1 at each effort level and scored lower.